Marisol, a freelance web developer, wants Claude Code to run builds and scripts for a client's online shop. She worries that a shell command could write files somewhere unexpected or contact a server she never intended it to reach. Her current habit is to watch the terminal closely while Claude works.

Bash sandboxing in Claude Code addresses both worries. With Bash sandboxing on, the shell commands that Claude runs execute inside a sandbox, which sets two limits. The first is where those commands can write. The second is which websites or servers they can reach, and Claude Code calls these hosts.

The exception is any command that matches a pattern in the `sandbox.excludedCommands` setting. Such a command can run unsandboxed, with the same access to files and hosts that Marisol has.